Three of four tabs are ticked off on Mei's list, and she can't recall what the last one was for. She maintains the ticket triage tools at a commuter ferry operator, where agents on a self-hosted Claude Managed Agents deployment will get tokens from Keycloak by way of workload authorization grants that the deployment signs.

The remaining tab on the deployment's Keycloak client is **Advanced**. There she adds a **Custom audience mapping** from the deployment's identity provider to the realm's issuer URL. That URL looks like this:

```
https://keycloak.example.com/realms/tickets
```

The value is the realm's address. The MCP server's URL belongs elsewhere, in the **Audience** mapper of each client scope.

She can confirm the mapping before use. With its value changed, an agent's tool call in a new session must leave an `answer` of `invalid_grant` in the session's deployment log. Once she undoes the change, the same call must work.